**Reference: source identities on the EFS transcripts and review roles**

In the Amazon S3 Terraform setup file for Enterprise Frontier Safeguards (EFS), one IAM role can behave in several ways. The switch is the source identity, a name that Anthropic's caller sets when it assumes the role. (The published file is a review-only copy. Customers run only the file from the **Connect storage** dialog box.)

| Role | Source identity | S3 permissions that it unlocks |
|---|---|---|
| transcripts | `anthropic-efs-transcripts` | `s3:PutObject` under `transcripts/*` |
| transcripts | `anthropic-efs-transcripts-check` | write, list versions of, and delete a probe under `transcripts/test-setup/*` only |
| transcripts | `anthropic-efs-transcripts-removal` | list versions and `s3:DeleteObjectVersion` under `transcripts/*` |
| review | `anthropic-efs-review-removal` | list versions and `s3:DeleteObjectVersion` under `review-cases/*`, `review-summaries/*`, `review-notices/*` |

Both kinds of transcripts write must use SSE-KMS (`aws:kms`), name the bucket key's full ARN and carry `If-None-Match`. No identity on the transcripts role gets `s3:GetObject`. The review removal identity cannot delete under `review-responses/*`, and the review role's object read, write and `s3:ListBucket` statements all exclude it.

**Obtaining an identity.** The trust policy allows `sts:AssumeRole` only to a principal in Anthropic's AWS account that meets five conditions: `aws:PrincipalOrgID` equals Anthropic's AWS organization, `sts:ExternalId` matches, `sts:SourceIdentity` is on the role's allowed list, the principal's ARN fits the role's caller pattern, and the principal is not a role under a path. `sts:SetSourceIdentity` has the same conditions without the external ID.

**The extra gate on removal.** A Deny statement, `OnlyNamedRolesMayRemove`, applies when the caller asks for the role's removal identity. Any principal whose ARN is missing from that role's list of removal callers is refused `sts:AssumeRole`.